**A desktop failure stays on the desktop side of the turn**

Take a turn holding three calls in order: a computer `left_click`, a browser `navigate`, and a computer `type`. If the click fails, the `type` call is skipped and the `navigate` call isn't. That is how the tool runner in the Claude Python and TypeScript SDKs behaves when the beta browser and computer toolsets are both passed in `tools`: after a failure it skips the turn's remaining calls to that same toolset and no others.